# Worked example: reading a capabilities entry from the Claude Models API

This abridged example response from the Claude API's `GET /v1/models` shows part of one ModelInfo object:

```json
{
  "data": [
    {
      "id": "claude-opus-5-5",
      "capabilities": {
        "code_execution": { "supported": true },
        "context_management": {
          "clear_thinking_20251015": { "supported": true },
          "clear_tool_uses_20250919": { "supported": true },
          "compact_20260112": { "supported": true },
          "supported": true
        },
        "effort": {
          "high": { "supported": true },
          "low": { "supported": true },
          "max": { "supported": true }
        }
      }
    }
  ]
}
```

A complete object also carries `type` (always `"model"`), `display_name`, `created_at`, `deprecated_at`, `lifecycle`, `line`, `max_input_tokens`, `max_tokens` and `retires_at`. Here `capabilities` is populated, but it may be `null`.

**Can code the model runs call my other tools?** The top-level `code_execution` flag is true, so code run in the code execution tool can call the request's other tools. Programmatic tool calling and dynamic filtering for web search and web fetch work this way. Whether the code execution tool itself is supported is a separate answer, found in `capabilities.server_tools.code_execution`.

**Which context management strategies apply?** The overall flag and all three strategies are true in this entry. In general, each of the three strategy entries can be `null`.

**Which effort levels exist?** The excerpt shows `low`, `high` and `max`. The full `effort` object, covering reasoning_effort, adds `medium`, a nullable `xhigh` and its own `supported` flag.

**What about thinking?** That needs `capabilities.thinking.types`, not shown above. It has four entries: `adaptive` (the model decides whether and how much to think), `enabled` (extended thinking with caller-set `budget_tokens`), `disabled` (thinking off) and `between_tools` (thinking off, with short progress updates between tool calls returned as thinking blocks).